Claude artifacts, such as decks, docs and designs, can be built right in the chat where the user is already working. Claude can draw on the conversation itself, on skills, on attached files like meeting notes, a report or a photo of a whiteboard, and on connected tools such as a drive, calendar or team chat. After attaching a report, for instance, a user could write: "Make a six-slide Claude Slides deck from this report for my leadership team."